**I'm new to the Claude API. One conversation returns a 400 about thinking blocks on every single turn. The retry works, then the next message fails again. What's looping?**

Your retry probably strips the `thinking` blocks from that one request without remembering it did so. The 400 comes from preserved thinking's prefix check, which refuses a block when the conversation before it has changed. If the strip isn't recorded, the next turn is built with the refused blocks back in place, and the API refuses them again. This repeats on every turn for the rest of the conversation.

The strip needs two properties. It must be deterministic, so that the same blocks are removed every time, and it must be recorded, so that later requests for that conversation never send the refused blocks again.